An engineering manager under deadline has a part described only in writing. He asks whether it can be marked as though a drawing had come with it, so that it moves through design like the others.

The intake form contract of the claude-for-manufacturing plugin rules that out. Each line item has a required `geometry_path` field, which records how the shape of the part reaches the estimate. Its values are `C2`, `C1`, `B`, `A` and `none`, classified per line from `geometry_inputs`, the list of what the customer's package actually holds.

The value matters because it decides what the `rfq-to-quote` skill can do at its design step. A line is never relabelled to a path it is not, so written specifications alone stay `A` and do not become `C2`, the drawing case. Classifying only reads the package and never builds anything.